**We front our LLM gateway with OIDC. I figured the OS identity broker in Claude Desktop on 3P works with any OIDC provider, right?**

It doesn't. The broker is the operating system's Microsoft sign-in component, and for three flows (LLM gateway, Amazon Bedrock and Workforce Identity) Claude Desktop on 3P offers it only when Microsoft Entra ID is the identity provider. The `issuer` in your OIDC settings has to have the form `https://login.microsoftonline.com/TENANT_ID/v2.0`. That `issuer` lives in `inferenceGatewayOidc` for the gateway, `inferenceIdpOidc` for Bedrock, and `inferenceVertexWorkforceOidc` for Workforce Identity. For your gateway, the relevant keys look like this, with your tenant's ID in place of `TENANT_ID`:

```json
{
  "inferenceGatewayOidcAuthFlow": "broker",
  "inferenceGatewayOidc": {
    "issuer": "https://login.microsoftonline.com/TENANT_ID/v2.0"
  }
}
```